# Annotated timeline: one request that computes a standard deviation

This timeline follows a single Claude API call, made with the Python SDK, that uses the code execution tool. The tool gives Claude a secure, sandboxed container for Bash commands and file handling.

**Sending.** The entry in `tools` is what enables code execution. This version needs no `anthropic-beta` header.

```python
import anthropic

client = anthropic.Anthropic()

response = client.messages.create(
    model="claude-opus-5-6",
    max_tokens=4096,
    messages=[
        {
            "role": "user",
            "content": "Use the code execution tool to calculate the mean and standard deviation of [1, 2, 3, 4, 5, 6, 7, 8, 9, 10]",
        }
    ],
    tools=[{"type": "code_execution_20250825", "name": "code_execution"}],
)

print(response.to_json())
```

**Writing and running.** That one definition supplies two capabilities automatically: file operations (create, view and edit files) and Bash commands. To run Python, `claude-opus-5-6` writes a script with the file operations sub-tool and launches it from Bash, using the Python that is already installed. It can alternate between the two capabilities as often as the request needs.

**Staying offline.** Whatever the script imports has to be among the pre-installed libraries. The container cannot reach the internet, so nothing can be downloaded while the code runs.

**Getting output back.** The API executes each command on the server side and hands the output to Claude before the request ends. Your process is simply waiting on `create`: it runs none of this code and sends no `tool_result` blocks for it. The exception is a turn in which Claude also calls a client tool, meaning a tool that your application runs. In that case the code execution result is held for a later response.

**Reading the response.** The printed JSON alternates `server_tool_use` blocks, which record the commands Claude ran, with their tool result blocks. Claude's text comes after them.